**Adding a Claude Code marketplace by its `https://` URL**

An `https://` URL is a way to add a Claude Code plugin marketplace, a catalog that plugins are installed from, without using SSH at all. This applies when the marketplace is in a public repository. Because SSH isn't involved, SSH host key errors such as `SSH host key is not in your known_hosts file` and `SSH host key has changed` don't arise for that add.